A platform engineer at a consulting firm wants a script that opens a separate area in the firm's Claude organization for each client engagement, edits it along the way, and retires it at the end.

The Claude API beta reference gives five workspace endpoints to build on:

```
GET  /v1/organizations/workspaces
POST /v1/organizations/workspaces
GET  /v1/organizations/workspaces/{workspace_id}
POST /v1/organizations/workspaces/{workspace_id}
POST /v1/organizations/workspaces/{workspace_id}/archive
```

In order, these are List Workspaces, Create Workspace, Get Workspace, Update Workspace and Archive Workspace. On the bare `workspaces` path, `GET` lists and `POST` creates. Once a workspace ID is added, `GET` retrieves that workspace and `POST` updates it. For the finished engagement, his script sends a `POST` to the path that ends in `/archive`, since archiving has its own URL.